An esports team's match-analysis agent finds nothing where its opponent scouting notes should be. The session lists the notes correctly, the sandbox runs on the team's own server, and the developer started the worker process with the `ant` command-line tool.

The worker is the cause. The notes are a Claude Managed Agents memory store (public beta), a collection of text documents that persists across sessions. On self-hosted environments, the `ant` CLI worker does not mount memory stores. Downloading and syncing them is done by the SDK worker, `EnvironmentWorker`, which is available in Python, TypeScript and Go.

Running `EnvironmentWorker` in place of the CLI worker gives the agent its notes: it downloads each attached store to `/mnt/memory/<store-name>/` and reconciles that local copy with the store on an interval. Memory stores are not available on self-hosted environments on Claude Platform on AWS or Claude Models on Google Cloud (Anthropic managed).